**The Anthropic account team and self-hosted Claude Managed Agents**

Your Anthropic account team is the contact for self-hosted Claude Managed Agents. The team handles requests for access to the product and requests for access to the release archive download. No new request is needed if you belong to a Claude Console organization that already has access. In that case, sign in to the Claude Console at https://platform.claude.com and switch to that organization.